**The `competitive-analysis` command in Claude for Financial Services**

Anthropic's GitHub repository anthropics/financial-services, titled Claude for Financial Services, collects reference agents, skills and data connectors for investment banking, equity research, private equity and wealth management. Part of it is organized as vertical plugins, which bundle skills, slash commands and data connectors by financial-services vertical. One of these, the financial-analysis plugin, includes a slash command named `competitive-analysis`.

The command is defined in `plugins/vertical-plugins/financial-analysis/commands/competitive-analysis.md`, and the whole file reads:

```markdown
---
description: Create a competitive landscape analysis
argument-hint: "[company or industry]"
---

Load the `competitive-analysis` skill and build a competitive landscape analysis for the specified company or industry.

If a company/industry is provided as an argument, use it. Otherwise ask the user what they want to analyze.
```

The block between the dashed lines holds two fields. The `description` field states the purpose, "Create a competitive landscape analysis", and the `argument-hint` field, `[company or industry]`, shows what the user can supply after the command name. Either a single company or a whole industry is an acceptable subject.

Below that block are the instructions to Claude. The command file contains no analytical method of its own: it tells Claude to load the skill that shares its name, `competitive-analysis`, and to build the landscape analysis for whatever company or industry was specified. It also covers the case of a missing argument, directing Claude to ask the user what they want to analyze.

The repository's README states that nothing in it constitutes investment, legal, tax or accounting advice, and that users are responsible for verifying outputs.